**Creating a new version of the Financial Analyzer skill**

Creating a new version is how the Claude Cookbook notebook "Building custom Skills for Claude" (October 15, 2025) extends a custom skill that has already been uploaded. The process has two steps: edit the skill's files, then create a new version of that same skill. The example enhances the Financial Analyzer, a custom skill that calculates and interprets financial ratios, by adding healthcare industry benchmarks to `interpret_ratios.py` in the `analyzing-financial-statements` folder before the new version is made.